**Did Doctolib pick one Claude Code configuration at rollout and freeze it there?**

It didn't. Anthropic's case study says the Doctolib team revisits its default Claude Code configuration as new models arrive. At the time of the case study, the setup that Doctolib Staff Engineer Nicolas Klarman singled out was the Opus plan mode. His words were: "The Opus plan mode currently brings the best setup possible between quality of results and cost optimization." That is Klarman's assessment for Doctolib, and his word "currently" ties it to that moment, since the team re-examines its default when new models come out.